**Questions and answers on the Mintlify plugin**

*What is the plugin for?*
It helps build documentation sites with Mintlify. The plugin appears in the Claude plugin marketplace on claude.com, and its listing says that it turns non-markdown files into properly formatted MDX pages (MDX is the page format it works in), adds and changes content using components correctly, and automates updates to documentation.

*Does it only write pages?*
Page work is one of several key capabilities. Claude can create and edit pages with correct MDX and component syntax, and it can also restructure a site's navigation, update the site configuration, and open pull requests that carry the changes.

*How is it invoked?*
A user asks Claude for help with a Mintlify task of any kind, and the plugin's skill activates automatically.

*What do typical requests look like?*
The listing offers three. One adds something new: "Set up a changelog". Another revises an existing page: "Update the quickstart guide based on this user feedback". The third has Claude find what needs attention: "Use the mint CLI to get recent user comments and identify any pages to update."

*What happens if the plugin's built-in knowledge does not cover a task?*
The plugin includes a live documentation lookup for that case. It connects Claude to Mintlify's published docs, which Claude can consult as a real-time reference if the built-in knowledge is ever insufficient to complete the task.